Claude Managed Agents, a beta product on Claude Platform, has a HIPAA status of "Not eligible." The status applies to all Managed Agents sub-features. Outcomes are one of those sub-features: they let a session iterate toward a defined result while a grader scores the work against a rubric, and they carry the same ineligibility. The endpoints to which this status applies are `/v1/agents`, `/v1/sessions` and `/v1/environments`.